Last month a release manager at a furniture retailer, Daniel, lost track of which upload of the product-copy skill had passed review. His workaround is a sticky note reading "the Tuesday one", and he wants a dependable handle for the exact revision that was approved.

Each call to the Claude API's Create Skill Version endpoint, `POST /v1/skills/{skill_id}/versions`, returns a `SkillVersion` object, and its `id` field is that handle. The `id` is the unique identifier for that Skill Version. It addresses the version in paths, and it pins the version in references. Daniel has his pipeline save the `id` from every response beside the review record. The object's separate `skill_id` field matches the skill named in the request path, so it does not tell one revision from another.